**`ZoomMtg.BreakoutRoom.getBreakoutRoomOptions`**

`getBreakoutRoomOptions` is the Zoom Web SDK call that the Zoom plugin's breakout-rooms reference (anthropics/knowledge-work-plugins) recommends making before any breakout rooms are created. Its `success` callback receives a response, and the field to read is `response.result.isSupportBreakoutRoom`. Room creation should go ahead only when that field is true.

```javascript
ZoomMtg.BreakoutRoom.getBreakoutRoomOptions({
  success: (response) => {
    if (response.result.isSupportBreakoutRoom) {
      // Proceed to create rooms
    }
  }
});
```

The reference lists this check first among its best practices, under the title "Check Support Before Creating".